**Q: My subagent's prompt gives it a friendly name and has it greet the customer. What happens to that when the main agent starts calling it as a tool?**

Those lines come out. Step 4 of the skill in Anthropic's single-agent-loop-kit says a subagent called as a tool should be told that another agent calls it and that it never speaks to the user. That text can live in one shared file and be added when the tool makes the call. A persona, greetings or a way of addressing the user contradict that instruction, and they can end up inside the conclusion the subagent returns, so the skill removes them. Apart from those lines, the prompt stays as its owner wrote it.